Choosing the security vendor is up to the organization, and the organization's own agreement with that vendor governs its use of an endpoint detection and response (EDR) sensor in the Claude Cowork virtual machine. The software sits outside Anthropic's Services. In the agreement between the organization and Anthropic, it is classed as a Third Party Feature. This applies to the EDR integration on Claude Desktop, in beta for Team and Enterprise plans.